**Writing a runbook: first place to look when a memory store misbehaves?**

*Claude Managed Agents, self-hosted sandboxes, SDK workers. My draft says "check the session for an error event."*

Change that step to "read the worker's logs." The worker logs memory store mount failures and background-sync failures, and doesn't report them to the session. One session-side symptom is worth adding to the runbook. When a store can't be mounted at the moment the worker claims a work item, the worker fails that item, and the session sits `idle` with the `requires_action` stop reason and no error event. The log then names the cause, with lines such as `something already exists at the memory store's path` or `cannot create the memory store's folder`.